Localized results from Claude's web search tool don't require every location field. One detail is sufficient: a city name (`city`), a region or state (`region`), a two-letter ISO 3166-1 alpha-2 code such as `US` (`country`), or an IANA time zone ID such as `America/Los_Angeles` (`timezone`). The Claude API returns a 400 error for a country code that it doesn't support. Whichever details are sent go with `"type": "approximate"` inside the tool's `user_location` object.

```json
{
  "type": "web_search_20250305",
  "name": "web_search",
  "user_location": {"type": "approximate", "country": "US"}
}
```